**Q: Isn't the dice-rolling server from Claude's MCP quickstart just a throwaway demo? I assume I start over for anything real.**

You don't have to. The quickstart "Build your first MCP server for Claude" leaves you with a working MCP server, a program that gives Claude tools it can call, and it is ready to go in three directions:

- Grow it into your own product's tools.
- Wrap it in a plugin.
- Host it for people on claude.ai.

Keep in mind what the quickstart version is: about 50 lines of JavaScript with one `roll_dice` tool, running on your own machine. Authentication, hosting, and real tools are the parts you add afterward, on top of code that you already understand line by line.